A shell script that captures an agent ID from the `ant` CLI with `$(...)` reads standard output. If the script's author also wants an HTTP trace of that Claude API call, the trace has to arrive on a different stream so that it stays out of the variable. `ant` prints the request and response to stderr, and the flag that turns this on is `--debug`. Agents are a beta resource, hence the `beta:` prefix.

```bash
AGENT_ID=$(ant --debug beta:agents create \
  --name "My Agent" \
  --model '{id: claude-opus-5-6}' \
  --transform id --raw-output)
```